"Noise floor" has an exact definition in `/claude-api hillclimb`, the workflow that tunes a Claude-powered app against a fixed eval. It is the half-width of a paired-difference confidence interval, computed on the metric chosen as the target. The sample size is the current n × R, meaning the number of cases times the number of reps. The data come from the baseline, at the rep count that the baseline was really run with.